`mail.host`, `mail.port`, `mail.from`, `mail.recipients`, `mail.username`, `mail.password` and `console.url` make up the full list of email-related settings on a self-hosted Claude Managed Agents server. The six `mail` settings describe the SMTP server, the sender, the recipients and the sign-in credentials for risk detection emails, and `console.url` gives the address that the alerts link to. Six of these seven settings come with no default value. The exception is `mail.port`, which defaults to `587`.